**`idp_hint=claude` troubleshooting order**

`idp_hint=claude` is the parameter and value that Claude adds to your authorization URL in sign-up from your connector (beta). When the two options in Claude's dialog box produce identical results, work through these causes in sequence:

1. The browser is logged in to your product, so your server might jump to its permission screen either way. Log out and retry.
2. Your authorization URL already carries its own `idp_hint` value, so Claude doesn't add its value. Tell Anthropic support.
3. Your server ignores the parameter. Review the code that handles `idp_hint`.